Find Funding, a feature of the State of Maryland's Maryland Community Compass platform, provides full-text search, filters, and profile-based recommendations over its database of funding programs. These help assemble a capital stack, meaning the mix of funding sources behind a project. On the platform's MCP server, which exposes read-only tools to Claude, the funding-related tools include:

```
search_funding
recommend_programs
get_program_details
```